Chloe, a QA engineer, reviews a session in which a tool returned a screenshot along with some text. The transcript shows the text and a short note counting items, but no picture.

That is the expected shape in the Claude Compliance API's local session messages endpoint. A `tool_result` block carries the tool's `name`, a `tool_use_id` pointing to the `tool_use` block it answers (or null), `is_error`, which is true when the tool reported an error, and a `content` array of text items only. Non-text items are omitted. The block signals the omission by setting `truncated` to true and adding an in-band item-count marker, the note Chloe saw.

`truncated` is also true when text items were shortened. For those, she can request the server maximum of approximately 1 MiB:

```
GET /v1/compliance/apps/sessions/local/{local_session_id}/messages?tool_result_max_bytes=-1
```